Step one of a karaoke app's release script sends song titles to Claude for short trivia blurbs. Step two must not begin until they are finished, and for now a teammate checks by hand and types "go".

A Java program using the Message Batches API can do that waiting itself by polling, which means asking for the current state at intervals:

```java
while (!batch.processingStatus().equals(MessageBatch.ProcessingStatus.ENDED)) {
    Thread.sleep(60_000);
    batch = client.messages().batches().retrieve(batch.id());
}
System.out.println("Succeeded: " + batch.requestCounts().succeeded());
```

Here `batch` is the `MessageBatch` that the Java SDK returned at creation. Each pass sleeps 60 seconds, an example interval, and then assigns the result of `retrieve(batch.id())` back to `batch`. That reassignment is what brings in the fresh status. After the status reaches `ENDED`, `batch.requestCounts().succeeded()` gives the number of requests that succeeded, which the script can log before step two.